Reading from and writing to Salesforce, Slack, BigQuery, Docusign, Jira or Google Workspace requires a two-way link between Claude and those systems. Access over that link follows the permissions already in place, which means Claude's view matches the user's view. The link is built on the Model Context Protocol (MCP), a universal standard for connecting AI applications to external data and tools, and in a Claude Cowork plugin it is called a connector.